A structural problem, as `/claude-api hillclimb` uses the term while tuning a Claude-powered app against a fixed eval, lies in how the edited artifact is arranged, not in what it lacks. Besides content that exists but goes unreached, two symptoms reveal it: the same review finding reappears round after round, or a single dimension such as a language or a provider trails whichever feature a round targets. The usual repairs are consolidating duplicated facts into one table, splitting a monolith file, and fixing the routing.